Mara, a product visualization artist, keeps taking screenshots of her Blender viewport and typing out object names so that an assistant can comment on her scene. The descriptions are always incomplete, and she still has to apply every suggestion by hand.

The Blender connector in Claude Desktop removes that relay step. A connector is a link between Claude and another application; this one gives Claude access to whatever scene is open in Blender, through Blender's Python API. Claude can therefore read the scene itself and work on it directly. Mara needs Claude Desktop running on the same machine as Blender, the connector added in Claude Desktop, an add-on installed inside Blender, and the connection started from Blender. The connector does not work on claude.ai in the browser.